A special education co-teacher uploads a science lesson that a colleague passed along with its heading cut off. It shows no title, unit or lesson number, and she wants it matched to its OpenSciEd original.

For an uploaded or fetched lesson with no recoverable position or title, the `k12-lesson-differentiation` skill (anthropics/k12-teacher-skills) tells Claude to search the Learning Commons Knowledge Graph by standard. It calls `find_curriculum_lessons` with `author="OpenSciEd"` and the identifier retrieved when the standard was resolved:

```
caseIdentifierUUID=<uuid from step 1>
```

This mode does not apply when a teacher has only named the lesson.

The search can come back empty. OpenSciEd lessons align to Multi-State (NGSS) standards only, so the UUID of a state-specific Performance Expectation that has no exact crosswalk returns no results.